**One tool config shared across several Claude models: any trap?**

We route requests to different models but reuse one `web_search_20260209` definition with no extra fields. Experienced with the older tool, new to this one.

Check the `allowed_callers` default, which decides how the tool may be invoked. Earlier web search and web fetch versions, such as `web_search_20250305`, default to `["direct"]`, meaning Claude calls them itself. The `_20260209` versions default to the code execution caller only.

That default fails on models that don't support programmatic tool calling. The Claude API returns a validation error telling you to set the field. For those models, send:

```json
{
  "type": "web_search_20260209",
  "name": "web_search",
  "allowed_callers": ["direct"]
}
```

Be aware that this setting also turns off dynamic filtering, since it skips the internal code execution step.